**Error codes added to the Anthropic Java SDK in 3.24.0 to 3.26.0**

`organization_mcp_servers_disabled` and `organization_media_urls_disabled` are API error codes that the Anthropic Java SDK added in version 3.24.0 (2026-12-16). `schema_compilation_rate_limit_exceeded` followed in version 3.25.0 (2026-12-18). `cmek_not_approved` was added in version 3.26.0 (2026-12-21), specifically as an error code for message creation.